`"bypassPermissions"` is a value of `PermissionMode`, the type that controls tool execution in the Python Agent SDK. It bypasses most permission checks. It does not bypass all of them, because some controls still apply while the mode is active. The mode should be used with caution, a warning that the type definition itself carries:

```python
"bypassPermissions",  # Bypass most permission checks (use with caution)
```